**Questions from a Team plan member about Claude's file transfers**

*A friend on Pro has Claude upload files to cloud storage. Why can't I?*
File transfers with connectors, which let Claude send a file to a connected app or save one the app offers, are in beta. They are reaching Pro, Max, and Ultra plans gradually, with the Free plan to follow. On Team and Enterprise plans, sending and saving are both off by default.

*Who can change that?*
An Owner or Primary Owner, in Organization settings > Connectors. The File transfers area has File uploads to connectors and File downloads from connectors, and either one or both can be turned on. Each setting covers the entire organization.

*Will that unblock a connector tool we blocked?*
No. Blocked connector tools stay blocked.

*The owner turned it on, but my chat still can't send files.*
Start a new chat or Claude Code session, after updating the Claude app or Claude Code to the latest version. Some chats, including many older ones, can't send or save files. Chats also depend on Chat and Cowork unified, in Organization settings > Capabilities.

*Where can I use it?*
It works in chats in the new Claude experience on the web, Claude Desktop, Claude for iOS, and Claude for Android. It also works in Claude Code in your terminal, in VS Code, and on the web.

*Can a scheduled task upload a file for me?*
No. Scheduled tasks don't support file transfers, and neither do incognito chats or Claude Code sessions started with Remote Control.